**Incident review: the helper script that vanished from a custom Agent Skill**

*Background.* A reporting service on the Claude API uses a custom Agent Skill, which is a folder holding a `SKILL.md` file plus supporting scripts. Its `claude-opus-5-6` requests referenced the Skill with `"version": "latest"`, the setting that always resolves to the most recent version.

*What happened.* An engineer fixed a typo in `SKILL.md` and published a version containing only that file. A Skill version is a full snapshot and not a delta, so the scripts from the earlier version were not carried forward. Production followed `"latest"` and switched to the incomplete bundle at once.

*A detour.* The engineer's first repair attempt called `client.skills.create(...)`. That Python SDK method makes a brand-new Skill, and the `.id` it returns is a `skill_id`. The method for adding to an existing Skill is `client.skills.versions.create(...)`, whose `.id` is a version ID.

*Fix.* Upload the whole directory and pin the result:

```python
import anthropic
from anthropic.lib import files_from_dir

client = anthropic.Anthropic()

new_version = client.skills.versions.create(
    skill_id="skill_01AbCdEfGhIjKlMnOpQrStUv",
    files=files_from_dir("financial_skill"),
)

response = client.messages.create(
    model="claude-opus-5-6",
    max_tokens=4096,
    container={
        "skills": [
            {
                "type": "custom",
                "skill_id": "skill_01AbCdEfGhIjKlMnOpQrStUv",
                "version": new_version.id,
            }
        ]
    },
    messages=[{"role": "user", "content": "Use updated Skill"}],
    tools=[{"type": "code_execution_20250825", "name": "code_execution"}],
)
```

*Follow-up actions.*

1. Releases always send the complete `financial_skill` directory through `files_from_dir`.
2. Production requests carry a specific version ID, and `"latest"` is kept for development.
3. Reviewers confirm that the `name` in `SKILL.md` is unchanged, because a new version's `name` must match the one the Skill already has.